**Is there any way to measure what Claude Code actually does for my team's output?**

Yes. On January 29, 2026, Anthropic introduced contribution metrics in Claude Code as a public beta. The feature lets engineering teams measure how Claude Code affects their velocity by tracking two kinds of output: pull requests (PRs) shipped and code committed with Claude's help. It gets this data by integrating with GitHub, and the results show up in the Claude Code analytics dashboard. At launch, the beta was open to customers on the Claude Team and Enterprise plans.